Filling in Claude's otherwise empty notes between tool calls takes a supported model, such as Claude Sonnet 5.5, plus two things on the Messages API. One is the `"updates"` value for `thinking.display`, and the other is the beta header `thinking-display-updates-2026-08-18`. A request through Amazon Bedrock (bedrock-runtime) carries the beta inside its body, as this JSON fragment shows:

```json
{
  "anthropic_beta": ["thinking-display-updates-2026-08-18"],
  "thinking": {"type": "adaptive", "display": "updates"}
}
```

The feature being switched on is the display of progress updates, which is in beta on select models.